Kenji's research agent on the Claude API fires off many tool calls in each step, adding dozens of results to the conversation before the next request. He relies on automatic prompt caching, which puts one sliding breakpoint after the last cacheable block, but the busiest steps seem to lose their savings.

The likely cause is a lookup limit. Prompt cache lookup scans back only about 20 content blocks from a breakpoint, the marker that ends the reusable prefix. An agent loop that appends more than roughly 20 content blocks between calls can push previously cached content beyond that reach.

Explicit breakpoints are useful in this situation. Kenji can place up to four markers himself by adding `"cache_control": {"type": "ephemeral"}` to chosen blocks, rather than depending on one. Logging `usage.cache_read_input_tokens` on each response shows whether reads have recovered.